**`ZOOM_PHONE_SMART_EMBED_URL`**

`ZOOM_PHONE_SMART_EMBED_URL` is an optional `.env` key that overrides the iframe URL used for Zoom Phone Smart Embed. It appears among the standard keys in the Zoom Phone environment variable reference of the partner-built Zoom plugin for Claude. For the value, the reference points to the Zoom Phone Smart Embed docs, where the URL is an `applications.zoom.us` path.

```
ZOOM_PHONE_SMART_EMBED_URL=
```